The dynamic workflows feature gives an agent in Claude Managed Agents two abilities: writing workflows and starting workflow runs. A workflow is a program that runs many agents and combines what they return, and a workflow run is one execution of that program. The feature's release status is beta, and the status is the same on every model. A developer turns the feature on or off with the `workflows` setting in the agent's `multiagent` block.